**Users on flaky networks sometimes lose Claude's streamed answer partway. With the TypeScript thread helper, should I send their last message again?**

Resend the turn, but don't pass the message a second time. Call the helper's send method with no messages, and it re-sends the interrupted turn.

Your code has to make that call. The SDK helper for message threads (the beta Messages API feature that keeps a conversation on the server) does not retry a dropped stream. Its automatic recovery covers a different case: it replays the full conversation once when the API returns `thread_not_found`, `thread_already_continued` or `thread_continue_in_flight`. A broken stream is outside that list, so detect it in your application. In TypeScript, the helper needs `@anthropic-ai/sdk` 1.2.0 or later.